The work-queue drain is the loop in which a webhook-woken Claude Managed Agents self-hosted worker claims and services queued items until the queue is empty. Awaiting it inside the webhook's HTTP handler is a mistake, since a session run outlives the webhook delivery timeout. The handler should acknowledge the delivery and let the drain proceed in the background. Python uses `asyncio.create_task`, TypeScript uses a detached promise, and Go uses a goroutine off `context.Background()`.

```python
# drain() is your coroutine that empties the queue
asyncio.create_task(drain())  # not: await drain()
return {"status": "accepted"}
```